The message **Workspace settings updated.** marks the end of attaching a customer-managed encryption key (CMEK) to a workspace on Claude Platform. The Claude Console displays it after you click **Confirm**, and the attachment can't be undone. A second sign appears outside Claude: once the key takes effect, your cloud provider's audit log records the calls that Anthropic makes to the key, for example an AWS KMS key.